**The `command` field for a compiled Rust MCP server (macOS and Linux)**

`command` is the field in a Claude for Desktop server entry that says what to run. For a compiled Rust Model Context Protocol (MCP) server on macOS or Linux, it holds the absolute path of the binary. The entry lives under `mcpServers` in `claude_desktop_config.json`, keyed by the server's name. The configuration below tells Claude for Desktop that an MCP server named "weather" exists and that it is launched by running the binary at that path:

```json
{
  "mcpServers": {
    "weather": {
      "command": "/ABSOLUTE/PATH/TO/PARENT/FOLDER/weather/target/release/weather"
    }
  }
}
```